To find out which domains an Anthropic Cloud environment's container can reach under a limited network policy, read the List of String called `allowed_hosts`. Next to it are two Boolean flags, `allow_mcp_servers` and `allow_package_managers`. Together these three read-only attributes form the block `config.cloud.networking.limited`, found in the `anthropic_beta_environment` data source of the public beta Terraform provider `anthropics/anthropic`.